# Tutorial: a "queued" label for a chat window

A chat front end for Claude Managed Agents (beta, header `managed-agents-2026-04-01`) can show users whether their message has been handled yet. This tutorial uses the Python SDK.

**Send the message.** `client.beta.sessions.events.send` takes the session ID and a list of event objects. The text of a `user.message` travels inside a list of content blocks.

```python
client.beta.sessions.events.send(
    session.id,
    events=[
        {
            "type": "user.message",
            "content": [{"type": "text", "text": "Rename the helper in utils.py"}],
        },
    ],
)
```

**Derive the label.** Each event in the session's history has a `processed_at` timestamp, filled in when processing finishes. An event you sent has an empty value, `None` in Python, for as long as earlier events are ahead of it.

```python
for past_event in client.beta.sessions.events.list(session.id):
    if past_event.type == "user.message":
        label = "queued" if past_event.processed_at is None else "processed"
        print(past_event.id, label)
```

Three sent types would never earn the "queued" label: `user.define_outcome`, `user.custom_tool_result`, and `user.tool_result` are processed on receipt and come back already stamped.

**Prompt for the next message.** A `session.status_idle` event with `stop_reason.type` equal to `end_turn` says that the agent finished its turn or that you interrupted it. Either way, another `user.message` gives it more work, so invite the user to type.

**Treat a budget stop differently.** With `budget_reached`, the session's tracked list cost has hit its budget, and a typed message cannot restart it, nor can any other event. Tell the user that the budget must be removed or raised above the list cost already consumed, after which the paused work resumes automatically. The amount is in cents, so "2000" means $20.